Years of town-council minutes go into a civic-news tool that writes digests for residents. It runs on Claude Sonnet 5.6, and the largest towns are getting close to the amount of text that one request can hold. The maintainer proposes paying for Claude Opus 5.6 or Claude Fable 5.2 to get more room.

Switching would add none. The context window, meaning the tokens that a model can work with in a request, is 1M tokens on Claude Sonnet 5.6, Claude Opus 5.6, Claude Fable 5.2, and Claude Haiku 5.5 alike. All four also have a max output of 128K tokens on the synchronous Messages API.

The maintainer stays on `claude-sonnet-5-6` and divides the biggest archives across several requests. Any later choice among these four models has to rest on attributes that do vary, such as price, comparative latency, default effort, and knowledge cutoff.